**A Skill as a playbook**

A Skill on the Claude Platform works as a playbook for a procedure. An example of such a procedure is "generate the daily status report following this template." Claude reads the playbook and follows it. A Skill is a folder that can hold scripts and resources beside its `SKILL.md` instructions, so following the procedure sometimes means that Claude runs the bundled scripts itself. On the Claude API, that work happens inside the code execution tool's container.